Moving from a single task to ongoing work with Claude Tag can be learned in a set order. A learner first practices getting one task right, which starts with writing a request that Claude can work with. The next step is giving Claude ownership of larger tasks and continuing work, and the last is a review of the team's own habits. This sequence forms the later lessons of "Introduction to Claude Tag", a Claude Academy course.